**Where does Claude Managed Agents look for skills inside a GitHub repository? I put mine in `services/reporting/.claude/skills`.**

It looks in the `.claude/skills` directory at the root of the repository, so move your skills out of the nested service folder and up to the top level:

```
your-repo/
  .claude/
    skills/
```

Loading skills from a GitHub repository is the Claude Managed Agents alternative to uploading them: the skills stay in your codebase and are picked up from there. Timing matters as much as location. Discovery happens at session start, and a session is a single run of an agent. Have the skills in that root directory before you create the session that needs them.